**Five questions about keeping recent turns through a compaction**

*What does keep-tail compaction do?*
It is a way of using on-demand compaction on the Claude API. Claude writes a summary of the earlier part of a conversation, and your application sends the latest turns after that summary without changing a word. The feature is in beta, and requests opt in with the beta header `compact-2026-09-04`.

*Which request field tells the API how many turns to preserve?*
None does. The choice happens in your own code: you mark a cut point in the message history. Whatever comes before the cut is sent for compaction, and whatever starts at the cut is kept.

*Can I send the whole history and ask the API to skip the end?*
No. A compaction request summarizes each message that it carries, with no exceptions. A turn survives verbatim only when you leave it out of that request. Submit the older turns alone, take the block that comes back, and place it ahead of the turns you held back.

*Is there a downside to keeping many turns?*
Yes. Claude receives kept turns at their original length on later requests. A longer tail therefore means that the compaction recovers less context space.

*Where can I use it?*
Keep-tail compaction is offered in beta on six platforms, and the available models vary by platform:

- Claude API
- Amazon Bedrock
- Amazon Bedrock (bedrock-runtime)
- Claude Platform on AWS
- Claude Models on Google Cloud (Google managed)
- Microsoft Foundry

The `bedrock-runtime` route works differently from the others: you reach the feature through the InvokeModel API, and the beta goes inside the request body.